**If network policies deny outbound traffic from a sandbox, nothing gets out, right? Kubernetes, self-hosted Claude Managed Agents, heading to 0.20.0.**

That isn't guaranteed. Some Kubernetes network plugins let pings bypass network policies. On a cluster with such a plugin, a sandbox might be able to send data out inside pings even though your policies look complete.

The behavior depends on the plugin, so reading the policies won't settle it. As one of the security checks for the upgrade to 0.20.0, verify that pings from sandboxes are in fact blocked on your cluster.